Ten seconds is the longest Claude Code holds a tool call for a server that is on its first connection attempt after you resume a session. The situation arises because Claude can call a tool it knows from the saved conversation before the tool's Model Context Protocol (MCP) server has finished connecting. If the tool becomes available within that window, the held call runs. A server that misses the window causes the call to fail with the tool error `No such tool available`.